A sales coordinator tries to attach a screenshot in the Claude Office add-in and can't. The week before, the administrator had set the add-in to accept only attachments that someone had classified. He did that in `access_policies` by matching on whether a Microsoft Purview sensitivity label is present, without naming a particular GUID:

```json
{
  "effect": "deny",
  "action": "file.upload",
  "resource": {
    "type": "uploaded_file",
    "identifiers": [{ "type": "mip_label_guid", "exists": false }]
  }
}
```

`"exists": false` means unlabeled, so this identifier is the way to make the add-in refuse files with no label. On `uploaded_file`, the resource type for attachments, it also matches formats that can't carry a label at all, such as images, CSV and plain text. The screenshot is an image, so the rule refuses it along with unlabeled Office files.